**Three workspaces, one bucket, three selections**

Suppose three workspaces should all store their Sealed Safety Data in one Google Cloud Storage bucket that you own. Each of the three needs its own step: a selection in the Claude Console after the bucket passes **Test setup**, or an attach request through the Admin API after activation. Plan for reviewers as well, since your staff handle Safety Cases and Anthropic Human Review is never on in this arrangement. This is how customer-owned storage works under Enterprise Frontier Safeguards (EFS), which is in beta on Claude Platform.